Noor moved to a new apartment partway through her annual Claude Pro subscription, and her card now bills to the new address. With a data-heavy contract starting, she wants to step up to the plan with 10 times Pro's weekly usage today.

The address change affects how she gets to the Claude Ultra plan. When the billing address has changed, a user moving from annual Pro needs to cancel the Pro subscription and wait for its end date. After that date, she can sign up for a new Ultra subscription with the new billing address.

This differs from the case where the address stays the same. There, a remaining annual Pro balance greater than the Ultra price becomes an account credit toward future subscription costs, but that credit requires matching billing addresses. Noor's sequence is to cancel Pro, wait until it ends, and then subscribe to Ultra.